Of the two interactive tutorials that Anthropic suggests for learning prompt engineering with Claude, one is a GitHub repository filled with examples and the other is a lighter-weight version. Someone who prefers the lighter option works through it as an interactive spreadsheet. That spreadsheet is the Google Sheets prompting tutorial, and its address is https://docs.google.com/spreadsheets/d/19jzLgRruG9kjUQNKtCg1ZjdD6l6weA6qRXG5zLIAhC8.